**The Amazon Bedrock API key as Mantle bearer token**

An Amazon Bedrock API key serves as the bearer token when Claude Desktop on 3P (Claude Desktop on third-party inference) uses Amazon Bedrock Mantle, Bedrock's Anthropic-native API surface. The AWS setup has two steps:

1. Enable Claude models in the AWS account. The IAM Identity Center steps of the standard Amazon Bedrock setup are skipped.
2. Open the Amazon Bedrock console for that account, go to **API keys** and generate a key.

The key can be long-term or short-term.